**Q: I'm going single-table on DynamoDB. My understanding is that the riv2025-long-horizon-coding-agent-demo build plan wants key patterns written out per entity. Correct?**

Correct. Under `database_design`, `BUILD_PLAN_TEMPLATE.md` in `anthropics/riv2025-long-horizon-coding-agent-demo` advises that a single-table design define the PK/SK (partition key and sort key) patterns for each entity, and it gives this example:

```
PK=PROJECT#id, SK=ISSUE#id
```

For any DynamoDB design, the template asks the project's `BUILD_PLAN.md` to describe the table name, partition key, sort key and GSIs (global secondary indexes). For a SQL database, it asks instead for tables, columns, relationships and indexes. It also asks for access patterns, meaning how the data will be queried.